A university lab's systems administrator, Dr. Okafor, wants researchers who work on remote compute machines to stop relying on tool permissions that they granted weeks ago. Asking each person to clean up by hand has gone nowhere.

Two Claude Desktop on 3P keys switch off the saved **Always allow** approvals that version 20.10192.0 or later keeps for managed MCP server tools in Code sessions on SSH hosts. When `mcpPersistentAlwaysAllowEnabled` or `mcpWriteToolsAlwaysAllowEnabled` is `false`, Claude Desktop neither keeps nor uses those approvals.

The two keys differ on newer versions. In Claude Desktop 20.12914.0 or later, `mcpWriteToolsAlwaysAllowEnabled` no longer affects tools that the server marks as read-only, so their approvals continue. Setting `mcpPersistentAlwaysAllowEnabled` to `false` still ends the approvals for all tools, which makes it the key for Dr. Okafor's goal.